Attaching a customer-managed key is one step that can turn on the audit record of human access by Anthropic personnel for a platform that offers Claude to its own end users. Simply asking for that record does not work for such a platform, because it is not available on request for platform deployments. The recommended step is a conversation about the use case with the Anthropic account representative. This restriction concerns Access Transparency, whose events arrive through the Compliance API.